Running a Claude-powered app over 40 test inputs yields 40 outputs, and raw outputs do not yet show whether the app is working. Each one has to be converted into a score or marked as pass or fail. Generated code might pass when it compiles, and a JSON response might pass when it validates against its schema. The part of the eval that performs this conversion for every input is the grader.